Creating launch briefs with Skills and Projects saves 5-10 hours per launch for one of Anthropic's marketing groups, by the company's own account. The number appeared on January 26, 2026 in an article from the "How Anthropic uses Claude" series, in a list of teams building with Claude across the marketing organization. The group credited with this use was Product Marketing.